**Q: Somebody told me the goal picked in round 1 of a math-proof siege run isn't locked in. True?**

Yes, that's right. The plan brief of the siege skill (`/math-proof:siege`) says the goal is not fixed. At any later plan step, the judge sub-agent directing the rounds may set a new goal by writing a new OPEN `[GOAL]` line in the claims ledger, and that line is the goal from then on. The brief gives two reasons to do it: replacing the goal, for example when it turns out false, or raising it to a more significant statement once the current one is proved. It also warns that this flexibility "is no reason to aim low in round 1", so the first choice is made by the usual standard.